**I assume the LawVu connection to Claude is read-only, so it looks things up but changes nothing. Correct?**

No, it can write to LawVu as well as read from it. LawVu is a platform for in-house corporate legal teams, and its Claude marketplace listing says users can create new matters or intake requests, update matter status, and create tasks, all without leaving Claude. The listed tools reflect this, with names such as `create_matter` and `create_task` alongside retrieval tools such as `get_matter`. LawVu states that access is scoped to each user's own permissions and record access in LawVu.